**Can I strip the session ID and account ID from Claude Code's OTel metrics?**

Yes, each has its own switch. Out of the box, Claude Code puts both the account UUID and the session ID into the attributes of its OpenTelemetry metrics and events. Setting `OTEL_METRICS_INCLUDE_ACCOUNT_UUID` to `false` drops the account UUID, and setting `OTEL_METRICS_INCLUDE_SESSION_ID` to `false` drops the session ID. Set just one of them if you want to keep the other attribute.

```bash
export OTEL_METRICS_INCLUDE_ACCOUNT_UUID=false
export OTEL_METRICS_INCLUDE_SESSION_ID=false
claude
```

The names say "metrics", but both variables govern event attributes as well as metric attributes.